The Claude Console's **Usage** page shows the Anthropic-managed service account of Claude Managed Agents (beta) in two ways. That account, with an ID like `svac_...`, holds usage from sessions started with a workspace key or by a deployment. In the **Account** filter it is listed by its ID. With **Group by** set to **API key**, the account's usage carries the label **Managed Agents**.